**Q: I manage a few channels in Claude Tag. I tried to hook up our AWS role and got "This needs full Claude Tag management permission. Ask an organization owner." Is this a bug?**

No, that message reflects your permissions. Claude Tag's federated connections (a gateway, an AWS role, a Google Cloud identity, or an authorization server) are managed on the **Federated agent access** page, under **Claude Tag** in the admin settings sidebar. Changing them requires an organization Owner or an admin with full Claude Tag management permission. Channel managers can't connect a gateway, cloud role, or authorization server, and neither can admins whose Claude Tag permission covers specific channels only. Ask an Owner or a full-permission admin to make the connection from their own account.